Rather than pulling a whole project into memory, Claude Code looks for strategic routes to the answer it needs inside your codebase. The reason is that Claude's working memory is large but finite and cannot contain everything at the same time. That working memory is called the context window, and it is one of the concepts to keep in mind for using Claude Code effectively.